The Legal Brain Agent MCP server is meant for lawyers and corporate legal professionals. It lets them reach, directly from Claude, what its Claude marketplace listing calls "Japan's top legal database." There is a condition on use: a paid contract for LegalBrain エージェント (Legal Brain Agent) is required. The listing states this in Japanese as 「ご利用には、LegalBrain エージェントのご契約(有料)が必要です。」